Compaction block, 6, 7, 8: that order is what a Claude API application should hold after summarizing the first five messages of a conversation that reached eight in the meantime. The summary request contained only messages 1 through 5, so only those five are dropped. Messages 6 through 8 arrived while the request was running and stay behind the block, untouched. This is how the swap works in background compaction (also called async compaction), in beta on Claude Platform for select models.